A dependency-upgrade bot handles customer projects in many languages, and its author wants to know which installs can reach their registry once the agent's network is restricted.

In Claude Managed Agents (beta), a cloud environment with `limited` networking opens the following package hosts to the sandbox when `allow_package_managers` is `true`:

| Ecosystem | Hosts |
| --- | --- |
| Node.js | `registry.npmjs.org`, `registry.yarnpkg.com`, `nodejs.org` |
| Python | `pypi.org`, `files.pythonhosted.org` |
| Rust | `crates.io`, `index.crates.io`, `static.crates.io`, `static.rust-lang.org` |
| Go | `proxy.golang.org`, `sum.golang.org` |
| Java | `repo1.maven.org`, `repo.maven.apache.org`, `services.gradle.org`, `plugins.gradle.org`, `plugins-artifacts.gradle.org` |
| Ruby | `rubygems.org`, `index.rubygems.org` |
| PHP | `packagist.org`, `repo.packagist.org` |
| Ubuntu (apt) | `archive.ubuntu.com`, `security.ubuntu.com`, `ppa.launchpad.net` |

These come in addition to `allowed_hosts`, the environment's own list of reachable hosts, where a private registry would be added. The setting defaults to `false`. Anthropic maintains the list and can change it.